**Can someone give a concrete example of the files Claude outputs from a gene expression analysis?**

Claude Academy's genomic data analysis example compares adult and pediatric liver parenchymal cells, and in it Claude generated five files:

- A heatmap of the top 50 genes from each group
- A pathway analysis comparing pathway enrichment
- A detailed summary with gene statistics
- A full pathway analysis with complete pathway details
- A pathway summary table with summary statistics

The user in that example had asked Claude to go through the differentially expressed genes, create a heatmap, and identify the pathways or gene sets enriched in each sample.